**Chatting with Claude already speeds up my analysis. What does "working agentically" add, according to the scientists' course on Claude Academy?**

AI Fluency for Scientists (beta) points to a limit of chat: you direct every step, so the AI saves you time only while you are there. Working agentically means handing over a whole workflow, and the course's "Learn to work agentically" part teaches both how to do that and how to know whether you can trust the result. You finish with two things: a tested skill that does part of your work the way you would, and an agent that reports on your field every week.